**I figured retagging a chat, or moving it into a project, would reassign all its past cost. Right?**

Generally not. In Usage and Cost Analytics API reports that include chat and session tags, earlier usage holds on to the value it already had. That stays true when someone changes the tag afterward, and when someone moves the chat or session into a claude.ai project or out of one.

One exception exists: some older usage doesn't follow this rule after a move. Account for it when you review chats or sessions that have changed location. Chat and session tags label work outside projects, including Claude Code and Cowork sessions, and these reports are in beta for eligible Claude Enterprise organizations.